"Can your tool bring back the conversation I removed yesterday?" an editor at a translation agency asks the developer who maintains the company's claude.ai chat browser. The browser still shows a row for it, which raises false hope.

In a Claude Enterprise organization, deleting a chat in claude.ai also deletes its message content, attached files, tool-generated files and artifacts. The exception is a documented set of content that remains after a delete. The row persists because the Compliance API chat list (`GET /v1/compliance/apps/chats`) keeps returning the chat, with `deleted_at` populated and `name` empty. A request to `/v1/compliance/apps/chats/{chat_id}/messages` returns the chat's messages without their content.

So the message text is not available through these endpoints. The browser can avoid the confusion by checking `deleted_at` and labeling such rows as deleted in place of the missing title.